**We assumed the Compliance API logs every prompt that our backend sends to the Claude API. Which endpoint returns them?**

That assumption needs correcting. Anthropic's Compliance API does not include prompt text or model responses from Claude API workloads that authenticate with an API key. Prompts and responses from Claude Console are left out as well. The content endpoints, such as those for chats, files, and session transcripts, serve Claude Enterprise data only.

One exception exists: a flagged message that the Safety Cases API returns. Apart from that case, don't expect to retrieve what your API-key application sent or what the model answered. The Activity Feed surfaces administrative and resource events organization-wide, which is a different thing from that prompt and response text.